**Approve with changes for a `Bash` call in the Claude Agent SDK**

The approve-with-changes pattern for the `Bash` tool copies the tool's input, rewrites its `command` field, and returns the copy in an allow result. It runs inside `canUseTool` (`can_use_tool` in Python), the callback that answers Claude's approval requests, after the user has approved. These lines turn `/tmp` into `/tmp/sandbox`.

```python
sandboxed_input = {**input_data}
sandboxed_input["command"] = input_data["command"].replace(
    "/tmp", "/tmp/sandbox"
)
return PermissionResultAllow(updated_input=sandboxed_input)
```

```typescript
const sandboxedInput = {
  ...input,
  command: (input.command as string).replace(/\/tmp/g, "/tmp/sandbox")
};
return { behavior: "allow", updatedInput: sandboxedInput };
```